**Does the model decide when to run an MCP Prompt?**

*My understanding was that the LLM picks a Prompt from the server whenever it thinks one is relevant.*

That describes the wrong primitive. Under the Model Context Protocol (MCP) specification, version 2026-07-28, Prompts are the user-controlled server primitive: interactive templates that are invoked because the user chooses them. Think of a person typing a slash command or selecting a menu option. Among the three primitives, the building blocks an MCP server provides, the model-controlled one is Tools, which are functions exposed to the LLM for taking actions. Resources, the third, are application-controlled, with the client attaching and managing them. For Prompts, the choice belongs to the user.